Top-level `await` is how Claude's Python code calls tool functions in programmatic tool calling, the Claude API feature that runs those calls from a code execution container (version `code_execution_20260120` or later). Each function returns a string, so the code parses any result it needs as structured data:

```python
rows = json.loads(await query_database({"sql": "<sql>"}))
```

Here `query_database` is a developer-defined tool, and `json.loads` turns its returned text into rows.